An engineering lead sees Claude Code complain that a custom `/steward` isn't loaded. Searching the repository, she finds `.claude/skills/steward/SKILL.md` and is about to delete it as the obvious culprit.

She should leave that file as it is. PR Steward reads it as instructions, and so does the watch, which is Claude's ongoing work on a pull request after the built-in `/ship` opens one or after the built-in `/steward` picks up one that's already open. Deleting it would take those instructions away.

A repository's `.claude/skills/steward/SKILL.md` doesn't cause Claude Code's messages about a custom `/steward` not loading. When such a message appears, the clash comes from somewhere else, so she should look for another skill or command named `steward`, then rename it or turn off the built-in command, and restart Claude Code.